**Decision guide: where a piece of text belongs**

The output contract of `k12-lesson-plan-creation`, one of Anthropic's agent skills for Claude for Teachers, determines where each piece of text goes in a lesson package and what form it takes. Every package has two teacher-facing documents, a lesson plan built on the subject file's section structure and an observation template, and some packages add student pages.

**If the text is a look-for, an anticipated misconception or the exit-ticket sort,** it appears on the observation template. That document also explains how to use it and leaves room to note what each student did.

**If the text is a task students will read,** the student page shows its student-facing wording and nothing more. The lesson plan shows that exact prompt with the teacher's script beside it.

**If the text is a script line about that prompt,** it points to the prompt instead of repeating it, for example "read the story in the box aloud".

**If the task is oral or teacher-led,** nothing prints on the student page for it.

**If the text is the academic standard,** it is quoted verbatim once and only once. Any other reference, such as prerequisite grounding or a forward connection, gives the standard's code and a gist of ten words or fewer.

**If the text seems important enough to highlight,** it qualifies only as one of the few moments a teacher must not miss: a warning, a collect-before-moving-on, or a phase's one make-or-break move. Emphasis applied everywhere on a page leaves nothing standing out.